**Q: Both server-side and client-side fallback work for my model. Coin flip?**

No, pick server-side fallback. Both approaches get a refused Claude request answered by another model, but they differ in how many requests that takes. With server-side fallback, the API does the retry and one request is enough. With client-side fallback, the beta SDK middleware receives the refusal and then sends your request again to the next model on your list, which makes two. That difference is why server-side fallback is the preferred option whenever it's available to you. The SDK middleware is the one to reach for when you use a Claude SDK and the API can't retry for your model or platform.